No change proceeds until the user approves it, according to the Claude marketplace listing for one Amazon advertising plugin. Under that condition, the listing says, the tool handles budgets, bids, keywords and targets, and it builds Sponsored Products, Sponsored Brands and Sponsored Display campaigns. The tool described this way is Markifact's Amazon Ads MCP, which comes through the plugin named Amazon Ads by Markifact.